A developer may run `/status` in Claude Code, find neither a **Google Cloud sign-in** nor a **Microsoft Foundry sign-in** row, and read `your admin can allow browser sign-in on the admin console's Claude Code page` in the **Managed settings (remote)** row. Model requests are then signed with that developer's own credentials instead of an in-app sign-in. The cause lies in the Enterprise Admin Console: in-app Workforce Identity or Entra ID sign-in uses the `broker` flow, and the administrator hasn't yet allowed browser sign-in as the broker's replacement.